Tool-change blocks (`tool_addition` and `tool_removal`, Claude API beta `mid-conversation-tool-changes-2026-07-01`) have a stricter placement rule than plain text in a mid-conversation `role: "system"` message. The message holding them must come after a user message, such as the turn that carries `tool_result` blocks. Directly after a paused assistant turn ending in a server-tool result, a text-only system message is accepted, but a tool change returns a 400. Resume the paused turn first, and send the tool change afterward.